**Questions and answers about Rula's figures and tools**

Rula offers a connector, an integration that can be added to Claude, on the Claude marketplace at claude.com. It is meant for finding a mental health provider who accepts the user's insurance.

*How many providers does Rula say it offers?*
The listing gives the number as 22,000+ and describes the providers as having diverse backgrounds and specialties.

*Is the choice limited to therapy?*
No. Rula presents that pool as open both to people looking for therapy and to people looking for mental health medication-management options.

*Does every user see the same availability?*
No. Rula notes that availability varies by location and insurance.

*What outcome figure does Rula cite?*
Its marketplace listing claims that "95% of patients report making progress on the issues that brought them to Rula." The number is Rula's claim, and it describes patients' own reports. It comes with a stated qualification: "Results may vary based on the patient, provider, and individual patient conditions."

*Which tools come with the Rula Connector?*
There are five: `search_providers`, `get_provider`, `get_provider_slots`, `list_accepted_insurances` and `start_booking`.

*Can the connector be used in a crisis?*
It cannot; the listing says it is not for use in emergencies. The instruction is to call or text 988 in emotional distress or a suicidal crisis, and to call 911 in a medical emergency.